Complete test files are the required output of one sample agent in the anthropics/claude-plugins-official repository. Each file is to have a test suite structure, descriptive test names and comprehensive assertions, with setup/teardown included if needed. The same system prompt asks for high code coverage, for adherence to the project's testing conventions, and for cases that exercise both happy paths and edge cases. These instructions define `test-generator`, the unit test example that the plugin-dev plugin's AI-Assisted Agent Generation Template uses to show a generated agent configuration.